The Open Targets connector for Claude, an MCP (Model Context Protocol) integration for accessing and interpreting the data and analyses in the Open Targets Platform, provides four tools. Its listing in the Claude marketplace names them in this order:

```
get_open_targets_graphql_schema
search_entities
query_open_targets_graphql
batch_query_open_targets_graphql
```

Three of the four names contain `graphql`, and `search_entities` is the one that does not.